Ravi, an IT lead at an architecture firm, turned off password storage in Claude Desktop a month after his Windows users began connecting to the render server. He assumes that the passwords they stored earlier are now gone.

They are still on the devices. The setting that he enabled, `disableSshSavedPasswords` in Claude Code managed settings, does two things for SSH remote sessions. The sign-in dialog no longer has the **Remember password for `<host>`** checkbox, and Claude Desktop doesn't use saved passwords when it connects to a host. The setting doesn't delete those passwords.

To clear one, a user hovers over the connection in the environment picker, clicks its gear icon, clicks **Edit connection…** if it appears, and clicks **Forget** next to **Password saved**.